**Timeline: httpx-aiohttp and its copy in the Anthropic SDK for Python**

The Anthropic SDK for Python vendors the httpx-aiohttp library, which means that the library's code is copied into the repository anthropics/anthropic-sdk-python, under `src/anthropic/_vendor/httpx_aiohttp/`. The NOTICE.md file there gives two dates and a rule for later changes.

**2025: the copyright year.** The library's copyright is © 2025, Karen Petrosyan. It is hosted at https://github.com/karpetrosyan/httpx-aiohttp and licensed under BSD-3-Clause.

**2026: the headers.** Anthropic PBC added a provenance header, recording the code's origin, to each of the copied files.

**The state that NOTICE.md describes.** The vendored version is 0.2.0, and a `LICENSE` file in the same directory holds the complete BSD-3-Clause text. NOTICE.md credits the library and its copyright holder, and it says that this attribution records provenance only. It adds that the authors of httpx-aiohttp neither endorse nor promote anything in the SDK.

**At any later update.** Whoever refreshes the copy is told to re-copy the code from upstream. NOTICE.md keeps a list headed Modifications, which describes how the SDK's copy departs from the original, and each item on it is to be re-applied if upstream still lacks that change. An edit that is not already on the list must be recorded under Modifications.